**New to this. I opened the Claude Cookbook notebook on multi-agent latency and can't find the sample problem the agents are supposed to solve. Am I missing something?**

You aren't. "Multi-agent teams under latency pressure and budgets" has no task built in. It is Python starter code for a lead agent, its helpers and a shared team clock, and you bring the tools, the prompts and the question.

What it does include is a short smoke test at the end, which shows the clock reaching every agent. The clock is the line, such as `[elapsed 252s]`, that gets appended to an agent's newest user message before each turn. A run keeps its own log, and from that log you can check that every agent on the team saw the clock.